**I just became an Owner of our Claude organization, and someone mentioned an audit screen for Claude Tag. I've been clicking around and can't spot it. Where is it, and what's on it?**

The screen is called **Activity**, and you can reach it in two ways. Go directly to `claude.ai/admin-settings/claude-tag/audit`, or select **Claude Tag** in the admin settings sidebar and then **Activity** under it. It opens for Owners, so your new role covers it.

The page has three tabs. **Scheduled work** lists the routines set up in channels across your organization. **Memory** shows the files Claude has saved for each workspace or channel. **Network events** offers a best-effort hourly JSON export of the outbound requests Claude made through Agent Proxy.